**A pairing conversation: what happens when the change gets big?**

Two developers were reading the Python definition of an engineering lead in Claude Managed Agents (beta). A lead is the coordinator of a multiagent session, and this one delegates to a concurrency reviewer and a test writer.

"For a small patch I follow it," the newer one said. "One reviewer agent, spawned as three threads with the same paths and invariants, so the passes are independent. The test writer runs in parallel, and the lead merges and de-duplicates what comes back. What about a patch across many files?"

Her colleague pointed to a sentence in the lead's `system` prompt: "When the change touches more files than three reviewers can cover, start a workflow run that gives each file to a Concurrency reviewer instead." A workflow run, he explained, handles work with many pieces better than a roster does, and the prompt is where the developer states the switching point.

"Could the run pick the test writer?"

"Not with this config. The `workflows` block inside `multiagent` has its own list, and it is shorter than the one in `subagents`, which also names the test writer and `{"type": "self"}`."

```python
"workflows": {"type": "enabled", "predefined_agents": [reviewer.id],
              "inline_agents": {"type": "disabled"}}
```

She asked what a reviewer does with its file. He summarized its setup: it is read-only and covers race conditions, deadlocks, lost updates and retry/idempotency bugs. Its prompt confines it to the files it is pointed at and directs it toward unsynchronized shared state, lock ordering, non-atomic read-modify-write and retries that lack idempotency. Each finding is to come back as file:line, with the triggering interleaving and a suggested fix, and a clean result is to be stated plainly.